At a bank, the Claude Office add-in signs users in through the bank's own Entra app, set with `graph_client_id`. A systems administrator writes `extension_c2995f31…_gateway_url` on a trader's account and sees no effect.

Those attributes belong to Anthropic's app. With a bring-your-own Entra app the token comes from the bank's app, so the `extension_c2995f31…_<key>` attributes do nothing. The `update-user-attrs` command of the `claude-for-msft-365-install` plugin gives two ways forward.

One is a bootstrap endpoint, a hosted service that returns config to the add-in. The other takes three steps for each key he needs. He registers a directory extension on the bank's app, named exactly as the config key, here `gateway_url`. He adds it as an ID-token optional claim, so it reaches the add-in as `extn.<key>`. Then he puts the bank's app ID, without hyphens, into the `extension_…_<key>` name in his Microsoft Graph commands.